**Workflows and Agents in Claude API Applications**

Some user tasks cannot be finished by sending Claude one request and returning its answer. A developer building on the Claude API has two strategies for tasks of that kind: workflows and agents. Both exist for work that goes beyond a single request, and they differ in who works out the steps.

A *workflow* is a series of calls to Claude aimed at one specific problem. The steps are predetermined, which means that the developer decides in advance what happens first, what happens next and how the pieces connect. Claude is called along the way, but the sequence is already fixed when the user's task arrives.

An *agent* starts from different inputs. The developer hands Claude a goal and a set of tools, and Claude is expected to figure out how to reach that goal using the tools it was given. A developer who has supplied Claude with tools and let it work out how to complete a task has already built an agent, even without using the word.

| | Workflow | Agent |
|---|---|---|
| What the developer supplies | A predetermined series of steps | A goal and a set of tools |
| Who determines the route | The developer | Claude |
| What it is meant to do | Solve a specific problem | Complete the goal through the provided tools |

Choosing between the two comes down to how well the developer understands the task. Laying out steps ahead of time requires knowing what those steps are, so a well-understood task points toward a workflow, and uncertainty about the task points toward an agent.